**Q: Wide tables in Claude Code's fullscreen view now scroll sideways. I liked them wrapped. Can I get that back? Also, why do only some teammates see image previews?**

Horizontal scrolling with the mouse for wide tables and code blocks in fullscreen arrived in Claude Code 2.1.354 (December 21, 2026), except on third-party providers. To wrap them instead, set this environment variable:

```bash
export CLAUDE_CODE_HORIZONTAL_SCROLL=0
```

The previews are image thumbnails, which the same release added to the fullscreen transcript. They need iTerm2 3.7.9 or later. They don't appear in tmux or on third-party providers, so a teammate with an older iTerm2, a tmux session or a third-party provider won't see them.